**injectHandoffFunction()**

`injectHandoffFunction()` is the Kotlin function behind the "Handoff Relay" pattern in the Android virtual-agent example of the Zoom plugin, found in Anthropic's knowledge-work-plugins repository. It uses `webView.loadUrl(js)` to inject a listener for the `support_handoff` window event. When that event fires, the listener relays the handoff to Android code by calling `AndroidHandoff.handleHandoff(JSON.stringify(e.detail))`, which sends the event's `detail` property as a JSON string.

```kotlin
private fun injectHandoffFunction() {
    val js = """
        javascript: window.addEventListener('support_handoff', (e) => {
            AndroidHandoff.handleHandoff(JSON.stringify(e.detail));
        });
    """.trimIndent()
    webView.loadUrl(js)
}
```